**Identity token verification on a Claude Tag authorization server**

Identity token verification is the first duty of an OAuth 2.0 authorization server connected to Claude Tag. The identity token is the short-lived JWT that Claude presents in exchange for an access token. Verify it with a standard JWT or OIDC library, configured with the connection's issuer, JWKS URL, audience and expiry values. The token's `typ` header can be either `oauth-wag+jwt` or `JWT`, and your server must accept both. Check your library's settings, since some reject `oauth-wag+jwt` until they are configured to allow it.